**Troubleshooting: the Claude API TTFT figure looks fine, but users still stare at an empty screen**

*Symptom.* A dashboard for a chat application on the Claude API reports a short TTFT (time to first token), yet people wait many seconds before any text appears. The requests are ones where the model thinks before it answers.

*Likely cause.* The dashboard and the users are measuring different events. "TTFT" has two meanings in common use. One is the first token of any kind, thinking included. The other, used by many people, is the first output after thinking, which is better called time to first visible output: the delay until the first text, or the start of a tool call, gives a person or program something to use.

Whenever the model thinks first, visible output comes only after the thinking has ended. The gap between the two measures can therefore be many seconds.

*Diagnosis.* Open the timing code or the logs and find the event that stops the timer. If any token stops it, the figure is true TTFT and does not include the thinking period that users sit through. If the first text or tool call stops it, the figure is time to first visible output under another name.

*A change that does not remove the gap.* Altering the thinking display setting does not let visible output arrive before thinking is done; that ordering holds under every display setting. The setting is not harmless to try either, since a display setting can delay the first text. Like prompt caching, whose gain in seconds may be too small to see, and agent loop changes, which can add or remove seconds, it has to be timed on the actual workload.